The `anthropic_rbac_group` resource in the Anthropic Terraform provider has five read-only attributes. `id` is the ID of the RBAC (role-based access control) Group. `created_at` and `updated_at` are strings holding RFC 3339 timestamps, for when the group was created and when it was last updated. `role_ids` lists the RBAC Role IDs attached to the group, and `source_type` says how the group was created.